**Is the timestamp on Claude API webhook events a Unix number?**

*I set up an integer column for the event time, assuming Claude API webhooks send epoch seconds. Which field has the time, and is my column type right?*

The field is `created_at`, and an integer column won't fit it as delivered. On a `BetaWebhookEvent`, the envelope object of the Claude API's beta webhooks, `created_at` is a string containing an RFC 3339 timestamp, with the format `date-time`. Its value records when the event occurred. Look for it at the top level of the payload, beside `type`, `id` and `data`, rather than inside `data`. Either store the string, or parse it with an RFC 3339 parser first and convert the result to whatever your column needs.